Two sisters building a tool-rental marketplace have written down their architecture and their scope. Now they want to know what to build with, and whether they may decide new things while the code is being written.

According to Anthropic's Founder's Playbook, once architecture and scope are defined, Claude Code becomes the primary build tool for the MVP, the minimum viable product. Founders use it to generate, test, debug and iterate on the codebase. The guide sets a limit: each session should execute product decisions that have already been made, and it is not an opportunity to throw in new ones. If one sister thinks of a loyalty scheme halfway through a session on checkout, that session still covers only checkout. The stated goal is "a codebase whose structure you can explain, not just a codebase that runs."